The server prefix is the `ServerName:` part of an MCP (Model Context Protocol) tool reference, such as `GitHub:` in `GitHub:create_issue`. It states which MCP server holds the tool. When an Agent Skill (instructions that Claude loads from a `SKILL.md` file) leaves the prefix off and writes only `create_issue`, Claude might fail to locate the tool. That failure is a particular risk when multiple MCP servers are available, so a Skill should always include the prefix.